Some servers that expose tools and data over the Model Context Protocol (MCP), the open standard for connecting language models with external systems, are located behind an organization's firewall. AI agents can still reach those servers, in addition to the thousands that the community has built. According to Anthropic, the route to servers behind the firewall is through MCP tunnels.